Billed or unbilled, a refusal that Claude Fable 5.2 returns before producing any output still counts against your rate limits. Whether you pay for it depends on the refusal category, so no single answer covers every case. Moving the request to a different model can add a prompt-cache cost, and the mechanism that refunds that cost is called fallback credit.